Even a one-line edit can be made to wait for a consult. An executor model on the Claude API's advisor tool (beta) can be told that an advisor call must come, in the same turn or an earlier one, ahead of its first `write_file`, `edit_file` or state-changing bash call, however easy the task looks. Reading with `ls`, `cat`, `grep` or `find` is exempt. This checkpoint is the Hard rule, found in Anthropic's prompt for Haiku on mostly coding workloads and in its prompt for Opus executors observed to under-call.